During a Claude Messages API request, server-sent events can keep the HTTP connection alive, and one Anthropic SDK call is responsible for that. Rust code invokes it as `.create_stream()`, PHP as `->createStream()`, and Go as `.NewStreaming()`. C# and Java differ only in capitalization, with `.CreateStreaming()` and `.createStreaming()` respectively. Outside those five languages, the call is `.stream()`.